Two opposite mistakes await anyone who turns a production Claude API request into a prompt cache warm-up. Removing too much, namely the `thinking` and `effort` values of adaptive-thinking traffic, can produce a cache entry that live requests never read. Removing too little fails outright: the API answers `invalid_request_error` if the copy still streams (`stream: true`), still sets `output_config.format`, or still forces a tool through `tool_choice` `{"type":"any"}` or `{"type":"tool"}`. These rules govern requests sent with `max_tokens: 0`.